Oluwaseun Torres is wiring up automated security reviews for a startup's codebase and wants to know the minimum he must supply. In the claude-code-security-review GitHub Action from Anthropic, exactly one input is required: `claude-api-key`. It holds an Anthropic Claude API key and has no default value, so it cannot be left out. Every other input is optional.

The README attaches a condition to the key: it needs to be enabled for both the Claude API and Claude Code usage. A key enabled for only one of the two does not meet that requirement. Oluwaseun checks this, stores the key as a repository secret, and passes it in as the Quick Start does:

```yaml
- uses: anthropics/claude-code-security-review@main
  with:
    claude-api-key: ${{ secrets.CLAUDE_API_KEY }}
```